# How to Assemble the Complete RTMS Bot from the Zoom Plugin

This procedure follows the example bot for Zoom RTMS (Real-Time Media Streams) in `partner-built/zoom-plugin`, part of Anthropic's knowledge-work-plugins GitHub repository. The finished program performs five steps.

1. **Trigger RTMS.** Call `triggerRTMSStart(MEETING_ID)` to start it through the REST API. This step is optional.
2. **Wait for the webhook.** `waitForRTMSWebhook(MEETING_UUID)` resolves when `meeting.rtms_started` arrives, and its result becomes `rtmsInfo`.
3. **Connect.** Pass `rtmsInfo` and `config` to `ResilientRTMSConnection`, the JavaScript class responsible for mid-stream reconnection. An instance holds a signaling WebSocket (`signalingWs`), a media WebSocket (`mediaWs`) and a `reconnectionAttempt` count that begins at 0.
4. **Process media.** Send each `mediaWs` message through `parseMediaFrame`, then `processMediaFrame`.
5. **Shut down gracefully.** Listen for `SIGINT`, clean up, and exit with code 0.

```javascript
const config = loadConfig();

async function main() {
    try {
        await triggerRTMSStart(MEETING_ID);
        const rtmsInfo = await waitForRTMSWebhook(MEETING_UUID);

        const rtms = new ResilientRTMSConnection(rtmsInfo, config);
        await rtms.connect();

        rtms.mediaWs.on('message', (data) => {
            const frame = parseMediaFrame(data);
            processMediaFrame(frame);
        });

        process.on('SIGINT', () => {
            rtms.cleanup();
            process.exit(0);
        });
    } catch (error) {
        console.error('[RTMS] ABORT:', error.message);
        process.exit(1);
    }
}

main();
```

Step 3 hides three calls. `connect()` runs `connectSignalingWithRetry` with the `signalingUrl` and `sessionKey` from `rtmsInfo`, then `connectMediaWithRetry` with the `mediaUrl` and the new signaling socket, and finally `setupReconnectionHandlers()`. Should the connection fail, `connect()` logs the error and throws it again. The rethrown error reaches the `catch` block in `main()`, which handles any setup failure by printing an ABORT message and ending the process with exit code 1.